For most browser toolset members in the Anthropic TypeScript SDK, the driver's `input` is what the model sent. There is an exception for uploads: the model's `paths` and `document_ids` are not what reaches the developer's `confirm` step or the driver's method. Those two receive whatever the developer's file policy (`filePolicy`) returned. The member this applies to, in the beta `browser_toolset_20260801`, is `file_upload`.